Pausing for a slow tool on the Claude Messages API is done by delaying an answer. The application's async tool loop does this only if something is actually running; otherwise it replies at once. The pause lasts until one running call completes or the time limit runs out, and a single message then carries both the delayed answer and the late results. This is called holding the wait call, and it applies when Claude's response calls `wait` and nothing else.